**Why would a webhook change land in a different CloudTrail class than the rest of my agent calls?** I use Claude Managed Agents on Claude Platform on AWS and noticed the split.

Secrets are the reason. A webhook holds a signing secret and a vault holds credentials, so CloudTrail classifies the webhook and vault actions of Claude Managed Agents as Management events (the control-plane class), where they benefit from audit logging that is on by default. Every other Claude Managed Agents action on Claude Platform on AWS is a Data event, the class for high-volume, data-plane operations. When you sort agent activity, check whether the action touches a vault or a webhook. If it does, look under Management events; if it doesn't, look under Data events.